# Worked example: a background dependency auditor in the TypeScript Agent SDK

A team wants a subagent that looks over a repository's dependencies without blocking other work, uses no MCP tools, and stops after a bounded amount of work. They describe it with `AgentDefinition`, the type for subagents defined in code.

```typescript
import type { AgentDefinition } from "@anthropic-ai/claude-agent-sdk";

const auditor: AgentDefinition = {
  description: "Use to list outdated dependencies",
  prompt: "You inspect manifests and report outdated packages.",
  background: true,
  maxTurns: 12,
  disallowedTools: ["mcp__*"],
  model: "inherit",
  criticalSystemReminder_EXPERIMENTAL: "Report findings only."
};
```

The non-blocking requirement is met by `background: true`, under which an invocation runs the agent as a background task. The bound comes from `maxTurns: 12`: an agentic turn is one API round-trip, and the agent stops at that maximum.

For MCP, `mcp__*` in `disallowedTools` strips out the MCP tools of every server. Had the team objected to a single server called `github`, either `mcp__github` or `mcp__github__*` would have removed just that server's tools. Individual tool names work in the same array.

They chose `model: "inherit"` so that the auditor runs on the model of whichever agent spawns it. Deleting the line would hand the choice to Claude Code, which follows the subagent model order. A fixed choice was also possible through a full model ID or an alias such as `'haiku'`, `'sonnet'`, `'opus'` or `'fable'`.

The last field adds a critical reminder to the system prompt. As its suffix indicates, `criticalSystemReminder_EXPERIMENTAL` is experimental.